**Decision guide: is the knowledge-wiki quickstart a fit for your corpus?**

The knowledge-wiki quickstart in anthropics/claude-quickstarts builds a markdown wiki from a document set on Claude Managed Agents and answers questions from it. Four questions help in deciding whether to adopt it.

**Does the corpus change slowly and get queried repeatedly?** The README says the pattern suits any such corpus. It names M&A due diligence, which is the worked example, along with legal discovery and support over product docs.

**Is answer quality sufficient?** On the README's benchmark, a small model with the wiki scored within a point of a larger model searching the raw documents without a wiki, at about 1/15 of the price per answer. The small model did about 3 points better with the wiki than when searching the documents itself. That summary calls the models only small and larger. The notebook's recorded run used Claude Haiku 5.5 for the agents that read and Claude Sonnet 5.5 for the lead agent and the raw-documents baseline.

**Will you ask enough questions?** The README puts the one-time build at about $19 on the benchmark's average, and the recorded run cost about $16. On the benchmark's figures, the build pays for itself after about 240 questions against the larger model. The notebook measures these costs on your own run.

**Can you get your files into text safely?** Set `COOKBOOK_DOCS` to a folder of provenance-stamped `.txt` files. `kw.normalize_any` converts PDFs, Word, Excel, PowerPoint and email to text. The README warns that a counterparty's Office files are untrusted input. Convert them in a container, on a machine you don't mind exposing to a malformed file, or to text beforehand with a tool you trust.